**Q: Our Claude Managed Agents agents have names like "docs-bot|team=web|env=staging|fixes typos". It's ugly. What should we do instead?**

Split it over three fields. Claude Managed Agents (beta) gives each agent a required `name`, which is a human-readable label, a `description` that says what the agent does, and `metadata`, which holds arbitrary key-value pairs for your own tracking. In Python:

```python
agent = client.beta.agents.create(
    name="Docs Bot",
    model="claude-opus-5-6",
    description="Fixes typos in documentation.",
    metadata={"team": "web", "env": "staging"},
)
```

The `metadata` keys are yours to choose. `description` and `metadata` are both optional.